**Expected `iss`, `aud` and JWKS URL for bootstrap token validation**

A Claude Desktop bootstrap server, the HTTPS endpoint that returns user configuration, checks each bearer token's issuer (`iss`) and audience (`aud`) and verifies its signature against the provider's JWKS key set. The values depend on the provider.

| Provider | `iss` | `aud` | JWKS URL |
| - | - | - | - |
| Microsoft Entra ID (token version `2`) | `https://login.microsoftonline.com/TENANT/v2.0` | client ID | `https://login.microsoftonline.com/TENANT/discovery/v2.0/keys` |
| Okta custom authorization server | `https://YOUR_DOMAIN.okta.com/oauth2/AUTH_SERVER_ID` | audience configured on that authorization server | `<issuer>/v1/keys` |